An envelope reaches the general counsel of a mid-sized retailer, and one line makes her pause: the demand comes from a criminal investigation, not a civil lawsuit. She wonders whether her usual Claude workflow will handle it the same way as other requests.

It will not. The subpoena-triage skill in Anthropic's claude-for-legal repository (litigation-legal plugin) has Claude classify each subpoena as one of five types: third-party-docs, third-party-depo, party, CID (a regulator's civil investigative demand) or grand-jury.

For the first four types, the workflow continues. A grand jury subpoena is criminal and lies outside the skill's scope. In that case the skill tells Claude to stop, flag the subpoena for immediate criminal-counsel escalation, and escalate according to the plugin's profile file:

```
~/.claude/plugins/config/claude-for-legal/litigation-legal/CLAUDE.md
```

That file holds the department's escalation norms.